**How to go from repository signals to a shared MCP setup**

These steps follow `references/mcp-servers.md`, a reference file of the claude-automation-recommender skill. The skill belongs to the Claude Code Setup plugin, found under `plugins/claude-code-setup` in anthropics/claude-plugins-official on GitHub. MCP (Model Context Protocol) servers extend what Claude can do by connecting it to external tools and services.

1. **Read the dependencies.** Finding `@supabase/supabase-js` points to Supabase MCP, which is also recommended for Supabase-style needs such as auth plus database or real-time features. It lets Claude query tables, manage auth and work with Supabase storage directly. Finding `@aws-sdk/*` packages points to AWS MCP.

2. **Look for infrastructure work.** Terraform, CDK or SAM, Lambda functions, and S3 or DynamoDB usage also call for AWS MCP, whose purpose is AWS infrastructure management.

3. **Check where the repository is hosted.** A `.git` directory with a GitHub remote suggests GitHub MCP, which fits issue-driven development, PR workflows, GitHub Actions and release management. Through it Claude can create issues, review PRs, check workflow runs and manage releases. A GitLab-hosted repository suggests GitLab MCP.

4. **Search beyond the list.** The file covers common servers only, and it tells Claude to run a web search for servers tied to the codebase's particular services and integrations.

5. **Pick the scope of the configuration.** Put the server in `.mcp.json` for availability in that directory alone, or in `~/.claude.json` for availability in every project.

6. **Share it.** Check `.mcp.json` into git, the option that the file recommends, so that the whole team gets the same MCP servers.